A privacy counsel is checking a colleague's draft form letter for people who ask about their personal data, and she wants a list to check it against. Such inquiries are data subject requests, and the `/legal-response` skill in Anthropic's Legal Productivity Plugin names five key elements for a template that answers them.

The template should reference the applicable regulation (GDPR, CCPA, etc.) and give a specific timeline for response. It should state identity verification requirements. It should set out the rights of the data subject, including the right to complain to a supervisory authority, and it should supply contact information for follow-up. Several of these appear at the end of the skill's example template:

```
We will respond substantively by {{response_deadline}}.

[Contact information]
[Rights information]
```

The skill does not provide legal advice, and regulated communications especially should be reviewed by qualified legal professionals.